**Is there a record of retention changes and deletions on Claude Enterprise?**

*Q: Several older chats went missing in our Claude Enterprise organization last week, and I suspect another Owner adjusted the retention period. Is there somewhere I can check, or did we need to switch on tracking beforehand?*

A: Look in the audit logs. On a Claude Enterprise plan, all retention-related actions and changes are tracked there automatically. You can access the logs to monitor both changes to the custom data retention settings and data deletion events, which is what you need to compare against the missing chats. A settings change would fit what you saw, since saving a new period immediately deletes data outside it. Data deleted that way cannot be recovered.